Oliver sells handmade guitars and believes he knows his buyer precisely. He wants his ads shown only to people who like jazz, woodworking, vintage gear and one particular magazine, all at once.

Anthropic's small-business plugin advises against it. The Change Playbook of its ad-manager skill lists stacking narrow interest filters, which means layering several interest requirements so that the audience shrinks, as not worth doing. It gives two reasons: small audiences cost more per result, and the ad platform's own targeting usually beats hand-built layers.

The targeting changes that the playbook does consider worthwhile are different in kind. They are narrowing geography to the area the owner actually services, excluding existing customers from acquisition campaigns, and widening an exhausted audience when frequency (how often the same person sees the ad) is above 4. Oliver's four-filter idea is none of these.